Ravi writes Rust automation that cleans up his organization's resources and logs what was removed. It reads a generic `id` from every delete response, and he wants to know whether that is still the right field.

The Anthropic SDK for Rust moved away from it in two steps. Version 0.3.0, released on 2026-12-18, added resource-named ID fields, meaning fields named after the resource that was deleted, to Claude Tag delete responses and deprecated `id` there. Version 0.4.0, released on 2026-12-21, did the same for more delete responses. In those responses Ravi should read the resource-named field instead of `id`.

His backlog also has a ticket to set up Claude Tag Bundles from code. Version 0.5.0, released on 2026-12-22, added support for creating and renaming Claude Tag Bundles, along with support for Claude Tag Bundle credentials and domains.